"What's MEDDIC?" and "draft a cold email" are the kind of general-knowledge or one-off requests that a Claude Cowork user can simply ask, with no plugin involved. A request tied to the organization's own pipeline, playbooks, templates, or customers is different, and there a plugin (a pre-built toolkit for a role or workflow) is worth using. This dividing line comes from Anthropic's Claude Cowork product guide.